`/desktop` and `claude --desktop` became available on Linux desktops in Claude Code 2.1.335. The `/login` command was extended in the same release: it gained a way to finish signing in to an organization's gateway through the organization's identity provider, over SSH or on Linux with no display.

```bash
claude --desktop
```